**Any recurring habit for catching questionable labels in an eval for a Claude app?**

Periodically hand a strong model three things: the cases, the rubric (the criteria used for scoring), and a few graded transcripts. Then ask it where a reasonable person would disagree with the label. The wording of that question directs the review at the labels themselves and at the spots where they are open to dispute.

This habit is worth suggesting regardless of what an audit of the eval turns up. It pairs with a second standing practice, keeping the eval a living suite in which new production failure modes become cases, saturated items are hardened, and the judge is re-calibrated when it drifts.